`userContentController:didReceiveScriptMessage:` is the method where callbacks are processed in the iOS WKWebView lifecycle described by the virtual-agent skill of the Zoom plugin for Claude. That is step five of seven. Step six handles a different job in a different place: navigation and external links are routed in the WKNavigation delegate callbacks.